During code review, a senior programmer notices that a colleague added both the audio header and the participants header of the Zoom Windows SDK, and the build still fails. Both files are present, so she asks what else could be wrong.

The order is the problem, according to the Windows build-errors guide in the Zoom plugin for Claude, a partner-built plugin in anthropics/knowledge-work-plugins. The participants header uses the `AudioType` enum without including the audio header that defines it, so the audio header has to be included first:

```cpp
// Correct order
#include <meeting_service_components/meeting_audio_interface.h>      // FIRST
#include <meeting_service_components/meeting_participants_ctrl_interface.h>  // SECOND
```

The guide warns that the wrong order will fail:

```cpp
// ❌ This will cause errors!
#include <meeting_service_components/meeting_participants_ctrl_interface.h>
#include <meeting_service_components/meeting_audio_interface.h>
```

The errors it associates with this problem are C3646 on `GetAudioJoinType` and C2059. Her review comment can ask the colleague to swap the two lines.